The Compliance API's session endpoints differ in how many rate budgets they draw on. Local session endpoints, which cover sessions run on users' machines, count only against the shared limit of 600 requests per minute per parent organization. Remote session endpoints, which cover sessions run in the cloud, count against the shared limit and also against a second request budget keyed to the parent organization.